**One Claude tool for facts, math and science questions**

Ranking countries by population, taking a square root and looking up how far away Mars is are different kinds of task, yet a single tool handled all of them in a Claude Cookbook recipe from April 3, 2024. The example usage asked for the 5 largest countries by population (general knowledge), the square root of 1764 (mathematics) and the Earth–Mars distance (scientific data). Written with the Python `anthropic` SDK and the model name `claude-haiku-5-5`, the recipe routes each question to the Wolfram Alpha LLM API through a tool named `wolfram_alpha`, whose description names those same three areas:

```python
"description": "A tool that allows querying the Wolfram Alpha knowledge base. Useful for mathematical calculations, scientific data, and general knowledge questions.",
```